**What leaves my machine when Claude drives my browser?**

*The browser runs on my server, so I assumed nothing from it reaches the Claude API. Then I realized Claude must see the page somehow. What stays local, and how is the rest retained?*

With the browser use tool (`browser_toolset_20260801`), the browser session, downloads, and uploaded files remain in your environment. The screenshots, page text, and tab state that you return to Claude are different: they become part of your API request content. That content falls under the standard retention policy, or under your zero data retention (ZDR) arrangement if you have one. The tool is ZDR eligible, with restrictions applying to Covered Models. As a client-side tool, it involves no browser actions run by Anthropic and no retention of page content beyond standard API handling.